**Diagnosing a `ValueError` from `client.messages.create()` (Anthropic Python SDK)**

A `ValueError` raised by a non-streaming `client.messages.create()` call may signal that the Anthropic Python SDK expects the request to need more than approximately 10 minutes. Passing `stream=True` disables the error, and so does overriding `timeout` at the client or request level. The override does not guarantee an answer: if expected latency is longer than the timeout, the client ends the non-streaming connection and retries without having received a response.

```python
from anthropic import Anthropic

# Overriding timeout on the client disables the ValueError
client = Anthropic(timeout=1200.0)
```